**Q: My Claude Code allow list seems to be ignored. I added `"Bash(atlassian-api:*)"` and I'm still getting asked for permission. What am I missing?**

Claude Code permissions work by pattern matching against entries in `.claude/settings.json` or `settings.local.json`, and the wildcard syntax can be tricky. A pattern such as `"Bash(atlassian-api:*)"` should work, but it may need exact command matching, so try the exact command in place of the wildcard.

Check more than one file, too. Look at the global settings in `~/.claude/settings.json` as well as your local settings files. You can also build permissions up incrementally: when Claude Code asks, choose "Yes, and don't ask again for similar commands."